Failed checks and checks that reach the spend limit send no risk detection email on a self-hosted Claude Managed Agents server. A restart is a specific case: when it causes a daily check to fail, the email waits for the next daily check. Dismissed sessions follow their own rule, and risk detection emails about one only if a later review flags it again.